An intern at a solar-installation firm has the body of a setup function for the company's Claude agent, but the top of the file is empty and `cargo` reports three unknown types. The function creates an environment for Claude Managed Agents (beta), and in the Rust `anthropic` crate all three types come from one module:

```rust
use anthropic::types::beta::environments::{
    BetaCloudConfigParams, BetaLimitedNetworkParams, EnvironmentCreateParams,
};

let network = BetaLimitedNetworkParams::new();
let params = EnvironmentCreateParams::new("site-survey-env")
    .config(BetaCloudConfigParams::new().networking(network));
let environment_id = client.beta().environments().create(params).await?.id;
```

`EnvironmentCreateParams` is the request passed to `create`. `BetaCloudConfigParams` is the cloud config placed in `.config(...)`. `BetaLimitedNetworkParams` describes limited networking and accepts the needed hosts through `.allowed_hosts([...])`. They share a module because Managed Agents types sit with their resource, here `client.beta().environments()`.